**The `gcp` `provider_config` for a customer's bucket**

The `gcp` `provider_config` is the one part of the Admin API registration request that changes when a customer's Enterprise Frontier Safeguards (EFS) bucket is in Google Cloud Storage. It takes the place of the `aws` configuration that an Amazon S3 registration sends. The rest of the call to `POST /v1/organizations/external_storage` on Claude Platform stays the same, and that includes `user_profile_id`, which must be set at registration because it can't be added later.